A developer has designed a change to the Model Context Protocol (MCP) that would break existing implementations. The Maintainer of the affected area likes the idea, and the developer tells her team that it is as good as accepted.

She is a step ahead of the process. SEP-2148, the MCP Contributor Ladder (a Final process proposal created 2026-01-15), gives final approval on breaking changes and major spec revisions to Core Maintainers, the role with final authority over MCP's technical direction. Core Maintainers also hold the voting rights on SEPs (Specification Enhancement Proposals).

Their other privileges are approval of Maintainers, governance voting rights with an expectation of governance participation, and administrative rights to all MCP GitHub repositories. To see who holds the role, she can check `MAINTAINERS.md`, where each of them is listed as Core Maintainer.